Anthropic's guidance "Preparing your security program for AI-accelerated offense" tells teams scanning an existing codebase with an AI model to prioritize by exposure. The first targets are code that parses untrusted input, code that enforces an authentication or authorization decision, and code reachable from the internet, since a finding on those paths is most likely to matter. Legacy code belongs in scope too. Code written before current review practices, or whose original authors have moved on, has often had the least recent scrutiny and offers the most to gain from a fresh pass.